**Q: I'm fairly new to Claude Code. When Anthropic made auto mode the default, was the plan to silently switch every paid user over, even people who had chosen another mode?**

It wasn't. Anthropic's August 7, 2026 announcement treated Pro, Max, Ultra, and Team users differently depending on their settings. Users who hadn't set a default permission mode would receive an in-product notice, and their new sessions would start in auto mode automatically. Those who had already set a different default might see a one-time prompt asking whether they'd like to switch their default to auto mode.

Auto mode is the permission mode in which a classifier checks each of Claude's tool calls, taking the place of prompts that ask you to approve actions.